An overnight test run for a travel-itinerary assistant on the Claude API hits forty timeouts. In the morning the developer resumes the run, and it skips those forty attempts because each already has a row in the results file.

Attempts that never produced a scorable output belong in a separate sidecar file, `errors.jsonl`. Each entry there carries a failure class: harness/serving error, timeout, or served-model mismatch, the last meaning that a different model answered than the one requested.

Such attempts never go into `results.jsonl`. A row in that file occupies the `(case, rep)` slot, which identifies one repetition of one test case. A failed attempt sitting in the slot blocks resume and scores a plumbing problem as a model failure. With the forty timeouts written to `errors.jsonl`, their slots stay free for the resumed run.